**A Conversation About Trying MCP Tunnels on a Laptop**

"I want to test MCP tunnels on Claude Platform locally with Docker Compose," the new engineer said. "We were granted research preview access. Programmatic access is the recommended route, so I'll use that?"

"Does your laptop have an OIDC identity provider, such as a cloud VM metadata server or SPIFFE?"

"No."

"Then programmatic access is unavailable. Its setup component relies on Workload Identity Federation to fetch the tunnel token, generate the CA and server certificate, and register the CA with Anthropic. You'll use the manual flow, which also suits local development and testing."

"What changes?"

"You do those jobs by hand. Create the tunnel in the Claude Console first, because manual provisioning always begins there. Get the token from the Console, generate a CA and server certificate yourself, then register the CA in the Console. There is no `setup` service."

"I also have no MCP server to point it at."

"Save this minimal Python one as `mcp-tunnel/hello_server.py`."

```python
from mcp.server import MCPServer

mcp = MCPServer("hello-server")


@mcp.tool()
def hello(name: str = "world") -> str:
    """Say hello to someone."""
    return f"Hello, {name}!"


if __name__ == "__main__":
    mcp.run(transport="streamable-http", host="0.0.0.0", port=9000, stateless_http=True)
```

"How does it run?"

"As a compose service named `hello-mcp`, on the `python:3.13-slim` image. Its command is `pip install --quiet mcp && python hello_server.py`, and it listens on port 9000 over streamable HTTP."